**`content_scan.reason` on an `errored` plugin scan**

`content_scan.reason` changes role when a plugin's scan has `content_scan.status` set to `errored` in the Claude Enterprise Plugins API. An errored scan has no reportable result, so `assessment` is `null`, and `reason` explains why the assessment is missing. It does not name a concern about the plugin in that case. Naming a concern is its job when `assessment` is `warn` or `fail`. In any situation other than `errored`, `warn`, and `fail`, such as a `pass` or a scan still `processing`, `reason` is `null`.